**New to Claude Tag here. The Activity Feed shows names like `ccr_agent_proxy_profile_bound` and `ccr_agent_proxy_rule_created`, but I never created an agent or a proxy. What do these words mean?**

The event names use their own vocabulary for things you already know from Claude Tag:

* **Agent:** a Slack channel or a Slack workspace.
* **Proxy profile:** a Claude Tag Bundle.
* **Proxy rule:** a domain entry, or the hosts and paths that receive a Bundle credential.

So `ccr_agent_proxy_profile_bound` means a Bundle was attached, and `ccr_agent_proxy_rule_created` means a domain entry or a credential was added. These terms also apply to events from the Claude Tag API, which is in beta for Claude Enterprise organizations only.